# One run of `/pre-meeting`, in sequence

This sequence follows the instructions of the `/pre-meeting` skill in Claude for Financial Advisors, Anthropic's plugin for Claude Cowork, as it prepares a client review document.

**At the start.** The skill needs a household name and/or email address, plus the review timeframe (quarterly, annual or ad hoc). Claude asks if either is missing. Questions before the document is written cover only facts that the advisor alone holds, and none of them seeks permission to gather data.

**While gathering.** Claude pulls from connected systems such as the CRM, the portfolio platform and the planning platform. When there is a topic and a research platform such as Capital Group is connected (the skill calls this source 9), the `research-read` subagent reads it. The limit is three topics, and only the topic itself goes into each dispatch.

**Before the first save.** The analytics platform (source 8) needs a saved portfolio to run its analytics. Claude asks the advisor, in plain terms, to agree to that save. The request is made a single time in the conversation and shares a message with any data question not yet settled. If agreement does not come, the document goes ahead with the analytics left out.

**While assembling.** Claude is told to look out for milestone triggers in the data. Client data is handled as confidential, so the file includes only what this particular meeting needs. Research entries are placed first in Talking Points, exactly as they were returned. Where no topic existed or no research connector was present, the document makes no mention of the research platform.